`limit` is an optional numeric query parameter of the Claude Compliance API's List organization users endpoint, `GET /v1/compliance/organizations/{org_uuid}/users`. It caps how many results a response contains. When `limit` is omitted, the cap is 500. The smallest allowed value is 1 and the largest is 1000.